`@beta_tool` defines a synchronous custom tool in the Anthropic Python SDK, and a Python self-hosted worker for Claude Managed Agents (beta) cannot cancel such a tool when its session is stopped. The worker first waits for these calls to finish, for at most 150 seconds in total. Any tool still unfinished after that is left running, and the worker posts an error result for its call.